Analytics chat is a Claude Enterprise feature in which admins ask questions about usage in plain language and Claude returns charts. Anthropic's July 2, 2026 announcement gave two sample questions: "Which teams doubled their Claude usage this month?" and "Where are we getting the most value per seat?" The resulting charts can be exported and shared with stakeholders.